**Downgrade combined with an edit**

A downgrade combined with an edit is a Claude API request that does two things at once: it replays `thinking` blocks to an older model, for example Claude Fable 5.1 blocks to Claude Opus 5, and it changes earlier conversation content. As of 2026-09-03, such a request returns 200. The setting `prefix_mismatch_behavior`, which governs how edits to the history are handled, makes no difference to that status: `"error"` mode and `"drop_block"` mode both give 200.